An administrator who makes a mistake in a managed credential rule doesn't always lose protection in Claude Code. Suppose a `mask` entry has a regular expression in `extract` that lacks a capturing group. Because the entry still names a valid file or variable and uses a recognized mode (`mask` or `deny`), it is treated as `deny` until corrected. For a file, this fallback locks the `filesystem.disabled` setting the same way a written `deny` does, but nothing is enforced when managed settings switch off filesystem isolation. The handling applies to the `files` and `envVars` arrays of `sandbox.credentials` in organization-deployed managed settings.